**Ran `mypy` before starting our `anthropic` 0.x to 1.x upgrade, hoping for a to-do list. It reported nothing related. Are we already compatible?**

Probably you checked too early. `mypy` and `pyright` flag the needed changes only once version 1.x of the `anthropic` Python SDK is installed, so a clean run against 0.x says nothing about compatibility. Install 1.x and run the checker again.

At that point it should surface nearly all the required edits, and almost every one is mechanical. "Nearly all" leaves a gap, though. Build an inventory of call sites by searching your code for the removed and changed names, work from that list, and use the type checker's output to cross-check it.